# Questions and answers: credentials in a Claude Code LLM gateway rollout

**How many credentials are involved?**
Three, each with a different holder. The provider credential belongs to the gateway, which forwards it to the upstream provider. The gateway administrative credential, written `<gateway-key>`, belongs to the administrator, if the gateway product issues one for its admin or test interface. The developer key, written `<developer-key>`, is issued by the gateway to each developer.

**Why the placeholders?**
The rollout's checkpoints refer to credentials by placeholder so that you can tell which one is at fault when something fails. The provider credential has none: it is configured on the gateway and never appears in client commands.

**What is the provider credential, concretely?**
That depends on the upstream. An API key from the Claude Console serves for the Anthropic API. Amazon Bedrock, Google Cloud's Agent Platform, and Microsoft Foundry call for cloud credentials with model access.

**Where do credentials fall in the rollout?**
The five checkpointed steps are confirming that the gateway routes your models, issuing each developer a credential, testing Claude Code against the gateway, distributing the base URL and credentials, and verifying from a developer machine. Developer credentials are issued in the second step and distributed in the fourth.

**My minimal test request to `/v1/messages` returned `401`. Which credential failed?**
Find out who sent the `401`. When it comes from the gateway, check the key you presented, and send it in the `x-api-key` header if your gateway reads that header. When it comes from the provider, the provider credential configured on the gateway is wrong or expired.